When estimating what a tool-enabled Claude API feature will cost, first count input tokens (tool definitions in `tools` included) and output tokens, then check whether any tool bills for its own usage. Extra usage-based charges can come only from server-side tools; web search, for example, charges for each search it performs. Not every server-side tool does so, as web fetch has no charge beyond tokens. If the request uses only client-side tools, the token total is priced exactly as an ordinary request would be.